**Fixing an out-of-date detail**

Priya, a freelance translator, moved from Lisbon to Porto last month and dropped one of her working languages. She suspects Claude still holds the old details from earlier conversations. She would like to see what it has kept, correct her city, and remove the language altogether.

Claude's Memory feature gives her one place to do this. Everything Claude remembers is listed under Topics in Settings > Your Claude, and a user can edit or delete any item there. Priya opens Settings, goes to Your Claude, and reads the list under Topics. If she finds an item with the old city, she edits it. If she finds one about the dropped language, she deletes it. The cleanup matters beyond conversations, because what Claude remembers in chat also carries into Cowork, where users take their tasks.